**We wrote a validator that rejects a conversation unless the last assistant turn opens with thinking. Is it still right once we switch thinking modes?**

It is right only for extended thinking, the Claude API mode in which `thinking.type` is `"enabled"` and `budget_tokens` fixes the depth. That mode requires the final assistant turn to begin with a thinking block, which is the rule your validator encodes.

Adaptive thinking, selected with `"adaptive"`, has no such requirement: any kind of block may lead the final assistant turn. Relax the check for requests you migrate, for instance those to Claude Opus 4.6 or Claude Sonnet 4.6. The rule still describes thinking requests to Claude Haiku 4.5 and Claude Opus 4.5, because extended thinking is the only kind those models have.